**Which request parameter turns on orchestration mode? I can't find it.**

There isn't one. The mode is assembled from ordinary Claude API pieces, and the main loop of Anthropic's Python example sends this request whether the mode is on or off:

```python
with client.messages.stream(
    model=self.model,
    max_tokens=64000,
    system=SYSTEM_PROMPT,
    output_config={"effort": EFFORT},
    tools=[WORKFLOW_TOOL, BASH_TOOL],
    messages=self.messages,
    timeout=REQUEST_TIMEOUT_SECONDS,
) as stream:
    response = stream.get_final_message()
```

The example uses `claude-opus-5-6`, an `EFFORT` of `xhigh` and a 600-second timeout. Setting effort at the top level of the request needs no beta header. `WORKFLOW_TOOL` fans work out to subagents and `BASH_TOOL` runs commands.

`SYSTEM_PROMPT` stays the same for the entire session. Mode changes arrive instead as mid-conversation system messages inside `messages`, on the models and platforms that support them.